An attorney at a hotel chain is planning the last week of an inquiry and asks, "what do we still need?" She also wants to confirm that the warnings meant to precede interviews are on record. The internal-investigation skill in Anthropic's claude-for-legal repository, part of the employment-legal plugin, treats these as two query types.

Her first question is a coverage query. Claude is told to read `sources-checklist.yaml` and the `evidentiary_gaps` in `log.yaml`, then report checklist items still open, evidentiary gaps logged, and any accounts that reference sources not yet gathered. Her second, "have we documented Upjohn warnings," is an Upjohn query. For that, Claude checks the Upjohn item on the checklist and any log entries tagged as Upjohn documentation, and flags it if the documentation is not yet completed.